**Code review: summarizing a Managed Agents session in Python**

The function under review takes the parsed JSON of a session object from the Claude API's beta Managed Agents endpoint `POST /v1/sessions`.

```python
def summarize(session):
    done = session["status"] in ("idle", "terminated")
    broken = session["status"] == "rescheduling"
    worked = session["stats"]["duration_seconds"]
    passed = all(o["completed_at"] for o in session["outcome_evaluations"])
    cap = dict(session["budget"])
    return done, broken, worked, passed, cap
```

**`done`.** Counting `"idle"` as finished is wrong. Sessions start in `idle`, and the status means that the agent is waiting for input such as a user message or a tool confirmation. The ended state is `"terminated"`, which covers both errors and completion.

**`broken`.** The `"rescheduling"` status reports a transient error that is being retried automatically, so it should not be treated as a final failure.

**`worked`.** `duration_seconds` measures elapsed time since creation and freezes at the final update once a session is terminated. Time spent in `running` status, with idle time excluded, is `stats.active_seconds`. Both fields are optional, so use `.get()`.

**`passed`.** An outcome is a goal scored by a grader. Its `completed_at` is null during `pending`, `running` and `evaluating` and records when any terminal result was reached. That includes `max_iterations_reached`, `failed` and `interrupted`, so success needs a test for `satisfied`.

**`cap`.** `budget` is the enforced spend ceiling and is null when none is set, which makes `dict(None)` raise an error. `archived_at` needs similar care, since it is null unless the session was archived.

```python
def summarize(session):
    done = session["status"] == "terminated"
    retrying = session["status"] == "rescheduling"
    worked = session["stats"].get("active_seconds")
    passed = all(o["result"] == "satisfied" for o in session["outcome_evaluations"])
    return done, retrying, worked, passed, session["budget"]
```